# Reply to a cost audit that flagged an idle EFS bucket

An automated audit marked an Amazon S3 bucket, its KMS key and its IAM roles as unused. The bucket had been customer-owned storage for Enterprise Frontier Safeguards (EFS, in beta) until its workspace moved to a new bucket. The owner checked it through the Admin API with the Python SDK, using the credentials set up for customer-owned storage requests:

```python
client = anthropic.Anthropic()

storage = client.beta.organization.external_storage.retrieve(
    "estrg_01SDCCSbTxrXDpWc1phhtcfK"
)

print(f"status: {storage.status.type}")
```

The result was `draining`, shown as **Draining** in the Claude Console: no workspace uses the bucket now, but one did. The owner answered each finding.

**Delete the bucket: rejected.** After a move to a new bucket, or after you stop using one, the old bucket and Anthropic's access stay until everything inside is past the retention period and the bucket is gone from **Storage destinations**. Both must be true, and some objects remain even then.

**Change versioning and lifecycle rules, drop the IAM roles: rejected.** A **Draining** bucket keeps five things: the bucket, versioning, lifecycle rules, KMS key and IAM roles. If the storage destination can't be deleted, the Anthropic account team has to be consulted before access is removed.

**Retire the KMS key: rejected.** While the bucket is kept, the key must be neither disabled nor scheduled for deletion, because reads and writes both start to fail. A disabled key only needs enabling. A scheduled deletion has to be canceled within its waiting period of 7 to 30 days, and the key then enabled, since AWS leaves it disabled. Past that period, AWS KMS deletes the key and no one can read what it encrypted.